A board member has told Luis, chief technology officer of a mid-sized retailer, that competitors are rolling out AI coding tools to everyone at once and that he should match their speed by next month. Luis doubts that pace is what decides the outcome.

Anthropic's guide "Scaling agentic coding across your organization" backs his doubt. As of August 2025, it said: "The organizations seeing the most success aren't those who move fastest, but those who build the strongest foundations." The statement comes in the guide's closing look forward, where it describes agentic coding as a shift from human-written to human-guided development.

The guide follows that claim with advice on what to do first: a small pilot group, internal expertise, and the infrastructure for success, before scaling deliberately. Luis can bring the quotation to the board as Anthropic's observation at that date and propose those steps as his plan.